`renderDiagram()` is the drawing function in the code map template of the playground skill, from Anthropic's Playground plugin. It keeps nodes whose layer is on in `state.layers[n.layer]` and draws connections first so they sit under the nodes. A node has id, label, subtitle (the file path), x, y, w, h, layer and color; a connection has from, to, type and an optional label.

```javascript
const nodes = [
  { id: 'api-client', label: 'API Client', subtitle: 'src/api/client.ts',
    x: 100, y: 50, w: 140, h: 45, layer: 'client', color: '#dbeafe' },
  // ...
];

const connections = [
  { from: 'api-client', to: 'server', type: 'data-flow', label: 'HTTP' },
  { from: 'server', to: 'db', type: 'data-flow' },
  // ...
];

function renderDiagram() {
  const visibleNodes = nodes.filter(n => state.layers[n.layer]);
  // Draw connections first (under nodes), then nodes
  connections.forEach(c => drawConnection(c));
  visibleNodes.forEach(n => drawNode(n));
}
```